**An endpoint map for GitHub access in Claude Managed Agents**

GitHub access lets a Claude Managed Agents session mount a repository and work with the GitHub MCP server. It is a beta feature on every model and requires the beta header `managed-agents-2026-04-01`. Three endpoints frame it.

| Endpoint | Object | Role in a GitHub setup |
| --- | --- | --- |
| `/v1/agents` | Agent | Declares the GitHub MCP server URL, with no authentication token |
| `/v1/environments` | Environment | Holds networking settings such as `allowed_hosts` and `allow_mcp_servers` |
| `/v1/sessions` | Session | Mounts repositories through `github_repository` resources |

The feature's data-handling status applies to these same three endpoints. It is not eligible for HIPAA, a status shared by all Managed Agents sub-features. It is also not eligible for zero data retention (ZDR), except for self-hosted Managed Agents under Legacy ZDR.

One path beneath the sessions endpoint deserves its own entry. `GET /v1/sessions/{session_id}/resources` lists what a session has mounted and returns the ID used for updates to each resource. The SDKs and the CLI spell it as follows:

| Client | Call |
| --- | --- |
| CLI | `ant beta:sessions:resources list` |
| PHP | `$client->beta->sessions->resources->list()` |
| Java, Rust | `client.beta().sessions().resources().list()` |
| Go, C# | `client.Beta.Sessions.Resources.List()` |
| Python, TypeScript, Ruby | `client.beta.sessions.resources.list()` |

Every row names beta, sessions, resources and list in the same order; the casing and the separators differ.